# Design note: the reach of four control entries in the Claude Code VS Code extension

The Claude Code extension for VS Code has a command menu that appears when you type `/` in the prompt box. Four of its entries deal with control over a session, and each has a defined scope.

**Permissions** and **Hooks** both arrived in extension v2.1.269 and follow one pattern: they display what applies to the session, and they edit only what lives in your user, project or local settings.

- **Permissions** lists the session's Allow, Ask and Deny permission rules. You can add rules to those three settings levels or remove rules from them. Rules with another origin, such as managed settings or an approval granted for this session only, can't be edited here.
- **Hooks** lists the session's hooks by event. Hooks stored in user, project and local settings files can be added, edited or removed. Hooks with another origin, such as managed settings or plugins, can't be edited.

**Sandbox** (extension v2.1.280 or later) concerns Claude's Bash commands. It reports whether they run sandboxed, switches the sandbox mode, and accepts additions to the excluded commands.

**Enable Remote Control for all sessions** reaches beyond new sessions. It makes sessions connect to Remote Control automatically, and the change extends to sessions that are already open in VS Code. Switching it off disconnects those sessions. The entry requires extension v2.1.203, and covering sessions in your other VS Code windows requires v2.1.261.